A logistics software company hires a dozen engineers every month. Each time, an operations lead clicks through the Claude Console to invite them, add them to the right workspaces, and later remove the people who leave. Once a quarter she also copies the list of API keys into a spreadsheet by hand.

The Admin API on Claude Platform fits this work. It manages an organization's members, workspaces, invites, and API keys programmatically, replacing manual steps in the Claude Console. Her chores match its common uses: automating onboarding and offboarding, managing workspace access, and auditing API keys. The Admin API is available to both Claude Console and Claude Enterprise organizations.

A script for a Claude Console organization can start by listing members with the Python SDK:

```python
client = anthropic.Anthropic()

users = client.organization.users.list(limit=10)

for user in users:
    print(f"{user.id}: {user.email} ({user.role})")
```

The loop fetches more pages automatically, so `limit` sets the page size.